**Customer use** is the option a platform selects at the end of linking a Google Cloud project for Enterprise Frontier Safeguards (EFS, beta). The full sequence in the Verification Portal (portal.anthropic.com) runs as follows:

1. Open **Linked accounts** and click **Link account**.
2. Pick **Google Cloud** and enter the project ID.
3. Run the gcloud commands the portal displays, then click **I've granted access**.
4. Select **Customer use** and click **Verify**.

You can't unlink a project yourself, so confirm which Anthropic organization you're signed in to before starting.